`-32601` (Method not found) is the error that a Model Context Protocol (MCP) server returns to `events/*` requests, such as `events/list` or `events/poll`, when it does not offer the Events extension defined in SEP-3415 (created 2026-10-05). A client that does not implement the extension never sends those requests at all. The extension also has a version boundary: it is not defined under protocol revision `2025-11-25` or any earlier revision.